256 MiB is the line-range size above which a script's read is refused in Claude Code's Code Mode, a limit set in version 2.1.329 because such reads could consume gigabytes of memory. Scripts that define their own `log`, `preview` or `sleep` went the other way in that release: earlier Code Mode rejected them, and from 2.1.329 it runs them.